The value of `ZOOM_WEBHOOK_SECRET` comes from Zoom Marketplace. The webhooks environment-variable reference in the Zoom plugin, a partner-built Claude plugin in the anthropics/knowledge-work-plugins repository, gives its location as Zoom Marketplace -> Event Subscriptions -> Secret Token. That Secret Token is what the variable holds, and it serves for HMAC signature verification of webhook payloads.